**Judge output format in the Claude Cookbook RAG eval? JSON?**

XML, not JSON. In the end-to-end evaluation of the Claude Cookbook guide "Retrieval augmented generation" (July 2, 2024), the judge model, Claude 3.5 Sonnet, compares the RAG system's Generated Answer with a reference Correct Answer and replies in this shape:

```xml
<content>
<explanation>...</explanation>
<is_correct>true</is_correct>
</content>
```

The order is reasoning first, verdict second. The `<explanation>` element holds the judge's comparison of the two answers, such as which key points match and whether anything is contradicted or missing. The `<is_correct>` element follows with the ruling, and `<content>` wraps both.